Four tool calls for a ticket that only asked "where's my package" was the cost of two prompt lines in a support-desk example targeting Claude Opus 5: a mandatory 6-step procedure and the instruction "investigate fully even when the ticket looks simple." The same finding covered the prompt's hand-written reasoning scaffold, a `<scratchpad>` with "reason step by step," which belongs in a request parameter now instead of prompt prose. Both were described as fighting the model rather than steering it by Claude Code's audit command:

```text
/claude-api prompt-audit
```